A university library's catalogue overhaul has been running for eight months, and half the original team has moved on. Beatriz, the new project lead, keeps hearing proposals that she suspects were rejected in the spring, but nobody remembers the reasons.

Claude Tag can provide continuity through change. This is one shape of a standing responsibility, an ongoing job that Claude holds in a channel, and it suits work that runs for months while people rotate. Claude remembers what was decided and why, answers "where did we land on this," and points out when a new proposal contradicts an earlier call.

What Claude knows comes from the channel, including its history and the instructions and memory saved there, so the project's own channel is the place for this job. Beatriz documents the team's standard process and hands it to Claude there with automatic replies on.